**What's the quickest test that Claude Tag is answering in a Slack channel?**

Mention Claude in the channel and see whether it replies. If you didn't select that channel when you launched Claude Tag (Claude in your team's Slack, on Team and Enterprise plans), add Claude to it first:

```text
/invite @Claude
```

Then send a mention, for example:

```text
@Claude summarize what this channel decided this week and list any open questions
```

The test has passed when Claude answers in a thread under your message. Look at the end of that reply too: it closes with a footer that names the model and includes a **Configure** link. Run this check after launch, in a channel of the Slack workspace you paired.